**Is there an undo or revert step for agent changes in Claude Managed Agents? I want a rollback plan written down before our next prompt release.**

The rollback is done by pinning sessions. Past agent versions are immutable, so the configuration that worked before the release still exists under its version number. If the new system prompt regresses, create new sessions against the prior version while you debug. Supposing the release produces version 9 and version 8 was good, the Python SDK call is:

```python
session = client.beta.sessions.create(
    agent={"type": "agent", "id": agent.id, "version": 8},
    environment_id=environment_id,
)
```

Record the current `version` before you ship. Code that passes only the agent ID string keeps getting the latest version, which would be the regressed one.